**Customer picked another company after the run began. How do I swap targets?**

The agent is busy on a DCF model for the first company in Claude Managed Agents, and I'd prefer not to wait for its iterations to finish.

**Answer:** Send a `user.interrupt` event to the session. In Managed Agents (beta), that event pauses work on the current outcome, which is the rubric-graded result you set with `user.define_outcome`. It also marks the `result` field (`Result` in C# and Go) of the `span.outcome_evaluation_end` event as `interrupted`.

That frees you to start a different outcome. A session supports only one at a time, so wait for the end event with `interrupted`, then send a new `user.define_outcome` describing the second company's model along with its rubric.